Deleting and rebuilding a recurring job just to add a spending limit seems heavy-handed to the developer at a specialty coffee roaster. The job, a weekly agent that rewrites tasting notes, works well and only lacks a ceiling.

The existing scheduled deployment can be updated in place. Scheduled deployments are the beta Claude Managed Agents feature that starts sessions on a cron schedule, and their `budget` can be passed on update as well as on create. With the Python SDK:

```python
updated_deployment = client.beta.deployments.update(
    deployment.id,
    budget={
        "type": "limit",
        "max_list_cost": {"amount": "2000", "currency": "USD"},
    },
)
print(updated_deployment.budget.max_list_cost.amount)  # 2000
```

The printed `2000` confirms the stored amount, which is in cents and equals $20. That cap is copied onto each session separately, so it limits every run rather than the total. It takes effect for runs started after the update.